The `header` field of `injection_location`, enabled alone, is the narrower way to configure an `environment_variable` vault credential in Claude Managed Agents (beta). `injection_location` determines where in an outbound request the real secret replaces the sandbox's placeholder, and a header-only setting confines that to request header values for that credential. The reasoning has two parts: most services read an API key from a header, and request payloads are frequently built from content the agent is handling, which makes the body the broader exposure surface.